Some Claude Platform features can be used before they are part of the standard API. Experimental features and new model capabilities reach developers early through a value added to the request. Spreading one assistant turn across several Messages API requests is such a case: Resumable Messages are in beta on select models, and a request opts in by sending `resumption-2026-10-08` in `anthropic-beta`. Values of this kind are called beta headers.

```
anthropic-beta: resumption-2026-10-08
```